Amara finally has a call-logging request that produces Salesforce entries in the format her team likes. She keeps it in a notes file and pastes it into Claude at the end of each day, when she remembers to.

Claude in Chrome (all paid plans) can store the prompt as a shortcut, a saved prompt that can be run again. She clicks the shortcut icon below the successful prompt to save it. From then on she has two ways to start the workflow. She can set a schedule for when it should run next, or she can trigger it manually by typing "/" and selecting the shortcut. Because Claude uses her existing browser sessions, she logs into Google Calendar and Salesforce in Chrome before the workflow starts.